**Contents of the memory directory in a multisession project**

In the multisession development pattern for the Claude API's memory tool, the `/memories` directory is prepared with three kinds of content:

- A **progress log**, which tracks what has been done and what comes next.
- A **feature checklist**, which defines the scope of work.
- A **reference to any startup or initialization script** that the project needs.

A new session reads these files when it opens. Doing so restores the project state, so the agent neither re-explores the code base nor retraces decisions that were already made.